Twenty-four tool names appear on the Claude marketplace page for FactSet's financial data, and not one of them lacks the prefix `FactSet_`. In `FactSet_Fundamentals` and `FactSet_GlobalPrices`, for instance, the prefix comes first and the rest of the name follows the underscore. This set of 24 consistently prefixed tools belongs to the listing called FactSet AI-Ready Data.